His model of the single-cell atlas finished training overnight, and a cardiology PhD student now wants to carry what it learned over to a heart tissue slide. He is unsure how the second model is connected to the first.

The link is the `from_rna_model` method. In the scvi-tools skill of Anthropic's bio-research plugin, DestVI (the method that estimates cell type proportions per spot) is trained in three calls. The spatial AnnData object is registered with its `counts` layer, the model is built from the trained CondSCVI reference, and training runs with `max_epochs=500`:

```python
scvi.model.DestVI.setup_anndata(
    adata_spatial,
    layer="counts"
)

spatial_model = scvi.model.DestVI.from_rna_model(
    adata_spatial,
    sc_model
)

spatial_model.train(max_epochs=500)
```

`adata_spatial` holds his Visium spots, and `sc_model` is the CondSCVI model that he trained on the single-cell reference. The spatial setup call passes no labels key, whereas the reference setup uses `labels_key="cell_type"`.